**Annotated listing: four marked lines in an advisor request**

This Python SDK program uses the advisor tool on the Claude API, which is in beta. The tool lets an executor model doing a task consult a stronger advisor model during generation.

```python
client = anthropic.Anthropic()

response = client.beta.messages.create(          # (1)
    model="claude-sonnet-5",                     # (2)
    max_tokens=16000,
    betas=["advisor-tool-2026-03-01"],
    tools=[{"type": "advisor_20260301",
            "name": "advisor",
            "model": "claude-opus-5-6"}],        # (3)
    messages=[{"role": "user",
               "content": "Build a concurrent worker pool in Go with graceful shutdown."}],
)

print(response)                                  # (4)
```

**(1) One call.** The method lives under `client.beta`, and `betas` supplies the required header value. This single `/v1/messages` request covers the whole exchange, because Anthropic runs the advisor on its servers as a separate inference pass. Your code makes no additional trip, with one exception: if a turn pauses mid-call, you resume it by sending a follow-up request.

**(2) The executor.** The outer `model` value, `claude-sonnet-5`, is the model that carries out the task.

**(3) The advisor.** The tool entry needs `type` set to `advisor_20260301`, `name` set to `advisor`, and a `model` holding the advisor's ID.

**(4) What you see.** Advice arrives as an `advisor_tool_result` block within `response.content`. C# and Go developers find it under `Content`. The executor receives the advice text without the advisor's thinking and continues from there. With `claude-opus-5-6` as written, printing the response will not show you the guidance, since this advisor's advice is encrypted and only the executor can read it. Replace the ID at (3) with `claude-opus-4-8` to read the advice in your application.